`--debug` has no favorite resource. In `ant`, the command-line client for the Claude API, it can be added to any command, whether that command lists models, uploads a file or addresses a beta resource under the `beta:` prefix. In every case it prints the HTTP request and response to stderr and redacts API keys.

```bash
ant --debug models list
ant --debug files upload --file ./report.pdf
ant --debug beta:sessions:events list --session-id session_01...
```